Turning conversations into knowledge that can be searched and acted on is the outcome that one Claude marketplace listing attributes to an AI-powered meeting assistant. By that listing's account, the assistant gets there by recording meetings held on major conferencing platforms, producing transcripts of them and analyzing them. The assistant is MeetGeek.ai, the service behind the MeetGeek MCP Server.